**Is there any setup at all in which Claude Managed Agents qualifies for ZDR?**

There is one: self-hosted Managed Agents under Legacy ZDR. Outside that exception, Claude Managed Agents (beta) is not eligible for zero data retention (ZDR), and that status includes the agent toolset, the built-in tools such as `bash`, `read` and `web_fetch`. Both parts of the exception matter, since it names self-hosted Managed Agents and it names Legacy ZDR. Keep in mind too that Managed Agents sessions are stateful resources whose transcripts persist until you delete them. This data handling status covers the `/v1/agents`, `/v1/sessions` and `/v1/environments` endpoints.